A freelance developer is following a Remote Control session on claude.ai and wants to try an alternative approach without disturbing the main conversation, so she forks it. The new branch's transcript shows only this:

```text
This forked session could not be started. Fork the conversation again to retry.
```

She worries that she has damaged her original work. She hasn't. When a Remote Control session is forked from claude.ai, Claude Code runs the fork as a background session on her own machine, and this notice means it couldn't finish starting that background session. The session she forked from keeps running.

To retry, she returns to the original session, waits until it is idle, and forks it again.